A data engineer scans a small import service and gets back a report with zero bugs. She wonders whether a short, empty result means the job was left half done.

Under `report-spec.md`, the report rules of the Claude Security plugin for Claude Code, "No findings" is a complete report. The spec holds that writing it well, stating what was covered and what was not, is more valuable than a page of maybes. Her next step is to read the Coverage part of `CLAUDE-SECURITY-RESULTS.md`, which says what was examined and what was left out.

The rule, headed "No hedging, no padding," works in two directions. The report writer is told not to soften a real finding to be polite about the code, and also not to inflate a nit to look thorough.